Files belonging to one matter stay unread during work on another unless `Cross-matter context` is `on`. That restriction applies in Anthropic's claude-for-legal repository once matter workspaces are enabled in the regulatory-legal plugin. Under the same condition, Claude takes its matter-specific context and overrides from the active matter's `matter.md` and saves what it produces under `~/.claude/plugins/config/claude-for-legal/regulatory-legal/matters/<matter-slug>/`. These instructions come from policy-diff, the skill that compares a regulatory change against indexed policies.